**Q: Code review question: a pull request adds the string `task-budgets-2026-03-13` to our Claude calls. Is that a model version pin or something?**

It isn't a model name. `task-budgets-2026-03-13` is a beta header. Beta headers are how developers get access to experimental features and new model capabilities before those become part of the standard API. This one is required for task budgets, a beta feature that gives Claude an advisory token budget for an agentic loop.

In the Python SDK the header goes in the `betas` list of a beta Messages call, for example `betas=["task-budgets-2026-03-13"]` on `client.beta.messages.stream(...)`. The model is chosen separately through `model`, such as `claude-opus-5-6`. While reviewing, check that the same request sets `output_config.task_budget` and uses a model that supports task budgets on your platform.